An energy journalist is about to file a story and has used Claude to pull Rystad Energy research on the topic. Her editor asks a fair question: how up to date is the collection that Claude searched?

The Ask Analytics connector, which links Claude to Rystad Energy's analytics library, can answer that. It reports when the library was last synced, so that users know how current the material is. One of its two tools is named `get_latest_sync_date`, and the other is `get_relevant_documents`. The journalist can ask Claude for the last sync date and pass it to her editor alongside the dates and references of the Rystad documents that Claude found.